**When an allowed command is still blocked**

Marcus, a platform engineer, wants Claude Code to run most shell commands freely but never one particular destructive command. He has one settings entry that permits a broad group of commands and another that forbids the dangerous one, and he worries about which entry decides.

Those entries are permission rules. A permission rule allows, asks about, or denies a tool invocation based on the tool name and argument pattern. Rules are fine-grained controls layered on top of the broader permission mode, which sets the session's baseline approval behavior.

Claude Code evaluates rules in a fixed order: deny, then ask, then allow. The first match wins. The destructive command matches Marcus's deny rule first, so his broad allow rule never gets to approve it. A call that matches both an ask rule and an allow rule is asked about.